"See what Claude learned about you" is a button offered after a memory import in Claude's legacy memory experience, which a small number of Team and Enterprise organizations still use. Clicking it starts a new conversation with the prompt "I updated my memory. What did you learn about me?" In this experience, updated memory appears within 24 hours of a completed import. Imports are experimental, and Claude may not always successfully incorporate the memories brought from another AI provider.